**Q: How does sign-in work for the Agility CMS MCP server, and could an assistant end up with more rights than the person using it?**

Authentication is OAuth 2.0 against the user's existing Agility account, and the Agility CMS MCP server inherits the permissions that account already has. According to the connector's listing in the Claude marketplace, the server can't escalate access beyond what the account already grants. The listing states the simplest case directly: "Read-only users stay read-only." A teammate whose Agility account can only view content therefore gets the same limit when working through an AI assistant, even though the server includes tools for saving and deleting.